# Anatomy of a project activity row

The Claude API's beta endpoint Get Chat Project Usage (`GET /v1/organizations/analytics/apps/chat/projects`) serves organizations on a Claude Enterprise plan through an API key with the `read:analytics` scope. Its successful response holds an array named `data`, and every element of that array is a row describing activity in a project. The fields present on every row fall into three families.

**Identity.** Two fields say which project the row concerns. `project_id` is a tagged identifier, a string with a type prefix, in the form `claude_proj_...`. `project_name` is the project's name.

**Activity.** Three counters measure use. `message_count` is the number of messages sent in the project, `distinct_user_count` is the number of different users who used it, and `distinct_conversation_count` is the number of different conversations in it. Only the last of these can be null, which happens on aggregated rows where a distinct count cannot be computed.

**Origin.** Two fields record how the project began. `created_at` gives the moment of creation as an RFC 3339 timestamp, and `created_by` is a user object with an `id`, an `email_address` and a `type` whose value is always `"user"`. With placeholder values for the user, the pair looks like this:

```json
{
  "created_at": "2019-12-27T18:11:19.117Z",
  "created_by": {
    "id": "id",
    "email_address": "email_address",
    "type": "user"
  }
}
```

Both origin fields are null for a project that was deleted before attribution was recorded. `created_by` has a second cause of null: the creator's account no longer exists. A row with a timestamp and no creator therefore points to a removed account.